$0.08 per session-hour is the rate Anthropic charges for an agent's active runtime, and it is added on top of the standard Claude Platform token rates. Together the two charges form a consumption-based price. This is the pricing model for Claude Managed Agents, Anthropic's suite of APIs for cloud-hosted agents; the full details are in Anthropic's docs.